**Once a group has a pooled budget in Claude Enterprise, individual member limits still apply, correct?**

Correct. A pooled group budget is one shared monthly budget for a group, and member limits keep working beside it as a guardrail against unusually high individual use. Every request counts against both the group budget and the member's own limit, and a member stops at whichever runs out first. A person can therefore be stopped by their own limit while the pool still has room, or by an exhausted pool before reaching their own limit. Someone who hits a limit can request more from inside Claude, and that request goes to admins for review.